Logs from a construction-estimating assistant on Claude Opus 5.5 show two tickets with the kind `tools_changed`, and the developer nearly merges them as duplicates. They are different preserved-thinking breaks on the Claude API, where a replayed `thinking` block verifies only if what preceded it is unchanged. The `prefix_diff.py` comparison script tells them apart.

`tool_set_changed` means a tool was added or removed after the first request. The script shows `tools: X added` or `removed`. The usual sources are a tool listing fetched per request, or `tools` mutated after session start, such as a supplier plugin connecting late.

`tool_schema_changed` means the names are the same but description or schema text differs. The script shows `tools: X description changed at char N`. Here the lead is a description or schema built from templates or state, such as an estimating tool whose description embeds a live listing of materials.